Using the server API key as the credential for a new scheduled deployment on self-hosted Claude Managed Agents gives its timed agent runs an administrator's access. The credential used at creation decides what the runs can reach, and a person's sign-in would grant only the `user` role's default access. Replacing the key later doesn't end these deployments: their runs continue after the replacement.